**Can I search across calls with Claap in Claude? Keywords only?**

Keywords are one of two options. The Claap plugin in the Claude marketplace lets Claude search every call either by keyword or semantically, which means by meaning instead of exact wording. The calls arrive already labelled in four ways: by pain point, objection, feature request and competitor mention. A sales manager could therefore ask Claude what is being said across calls, such as which objections or competitor mentions come up, and the search runs over recordings that Claap has already tagged.